Account briefs are most useful when they are waiting before a rep opens the account, not built while the prospect is on hold. Claude Cowork can work through a target list every week with the Sales plugin's `/account-research` skill, given a request like this:

```
Set up a scheduled task for every Monday at 7am: run /account-research on the next five accounts in my target list and write each brief to the matching folder under Accounts.
```

The feature behind this is the scheduled task, which can also be set up from Scheduled in the sidebar.